**An event appeared on our Activity Feed a few minutes ago, and its index is higher than the checkpoint covers. Has something been tampered with?**

That alone is not a sign of tampering. A checkpoint is the signed statement covering the Access Transparency transparency log (in beta) up to a given size, and a fresh event can have an index beyond the latest published one. `axt-verify` calls this outcome Pending, and it is normal for a short time after an event appears.

`axt-verify run` does not fail on the event at first. It records the event and verifies it on a later run, once a checkpoint covers it. There is a deadline, though: if that takes longer than 24 hours, `run` fails the event.